# Worked example: a named review agent in a Claude Code background session

A developer has defined a project-scoped subagent called `code-reviewer` and wants it to handle pull request feedback unattended. A Claude Code background session suits the job, since it runs without a terminal and is listed in agent view, the research-preview screen behind `claude agents`.

**Launch.** From the trusted project directory, she runs:

```bash
claude --agent code-reviewer --bg --name "pr-1234-review" "address review comments on PR 1234"
```

`--agent` makes the subagent the session's main agent. `--name` sets the label shown in agent view, which would otherwise be auto-generated.

**Output.** The service that hosts background sessions wasn't running, so a startup line precedes the confirmation:

```text
Starting background service…
backgrounded · 7c5dcf5d · pr-1234-review
  claude agents             list sessions
  claude attach 7c5dcf5d    open in this terminal
  claude logs 7c5dcf5d      show recent output
  claude stop 7c5dcf5d      stop this session
```

Here `7c5dcf5d` is the short ID, followed by the chosen name. She checks recent output with `claude logs 7c5dcf5d`, opens the conversation in her terminal with `claude attach 7c5dcf5d`, and could end it with `claude stop 7c5dcf5d`.

**Resuming from another directory.** Later the session resumes while she is working elsewhere. Claude Code looks for the agent in the session's own directory first, which it does only when that workspace is trusted. It finds `code-reviewer` and restores the agent with its tool restrictions.

**If the agent had been deleted.** The session would still continue, but with the default tools in place of the agent's restricted set. A warning naming the agent would open the transcript.